The final quiz of the Claude Academy course "AI Fluency for students" has a passing score of 80%. A learner who scores exactly 80% passes, and so does anyone who scores above it, while a result below 80% does not pass. The threshold applies to the 8-question quiz that closes the course, and meeting it is what leads to the course's completion badge.